**Turning everything off doesn't change the conversation path**

Conversation content still arrives at Anthropic-operated infrastructure after every connection is switched off, if the provider is Claude Models on Google Cloud (Anthropic managed), Claude Platform on AWS, the Claude API, or Microsoft Foundry. On Foundry the reason is that the Claude models behind the endpoint run in an Anthropic-operated service. The managed-configuration keys that disable connections in Claude Desktop on third-party (3P) reach only telemetry, updates, and non-essential services; the provider's handling of conversations lies outside their control.